Passed to session creation in Claude Managed Agents (beta), `agent` takes one of three shapes. A bare agent ID string selects the latest agent version. An object with `type: "agent"` pins a chosen version. An object with `type: "agent_with_overrides"` alters parts of the configuration for the new session, which the other two shapes don't do. The three values look like this in Python:

```python
agent.id
{"type": "agent", "id": agent.id, "version": 1}
{"type": "agent_with_overrides", "id": agent.id, "system": None}
```